**Design review: four components checked against a Legacy ZDR arrangement**

An organization already holds a legacy zero data retention (Legacy ZDR) arrangement for the Claude API. Under it, Anthropic does not store prompts or responses at rest after the API response is returned, except where needed to comply with law or combat misuse. The reviewer's notes on a proposed reporting application follow.

**Component 1: summaries and calculations through `/v1/messages`.** The draft marks the whole endpoint as covered, which is too broad. Legacy ZDR reaches the Messages API and the Token Counting API feature by feature, according to Anthropic's feature eligibility table. The calculation step uses code execution, which is marked "No" in that table, so it falls outside the arrangement even though it travels over the same endpoint.

**Component 2: prompt trials in playground.** Playground is part of the Claude Console, and no usage in the Claude Console is covered. Label this step as outside Legacy ZDR.

**Component 3: a long-running agent on Claude Managed Agents.** Managed Agents is a stateful resource, and its session transcripts remain until you delete them. Legacy ZDR does not apply. Self-hosted Claude Managed Agents is the exception, because there you store the transcripts yourself. The draft should say which form it uses and who deletes old transcripts.

**Component 4: an external tool that receives report text.** Data processed by third-party websites, tools, or other integrations is not covered. The vendor may have a similar offering of its own, so read its data handling practices separately.

**General note.** The draft's retention summary should also state that flagged content and legal holds sit outside Legacy ZDR coverage.